An admin who wants to see whether an Office add-in triggered CPU or runtime error events during a Claude for M365 problem has to prepare in advance. Office on Windows records these events only once the `EnableLogging` policy is on, so a hang that happened before the policy was enabled is not captured. With the policy active, the add-in events can appear in the Office Telemetry Log.